**Q: What exactly does the Small Business plugin remember about my company after onboarding?**

The smb-onboard skill in Anthropic's Small Business plugin saves an owner profile under the heading `## Business context` in the Cowork session memory directory. Its template has fifteen fields. Business, Size (people, including the owner) and Top headaches (three of them) describe the company. Connected tools lists active connectors. Country, Currency and Financial year end hold the locale. Weekly cadence records a trigger phrase and day, such as "weekly check-in every Monday". Website, Brand colors and Logo capture the look, where these exist. Output preference, Notion destination and Canva brand kit govern skill output. The last field, Onboarded, is a date in YYYY-MM-DD form.